An explicit `null` is not what the Anthropic Go SDK sends for an unset optional request field; such a field is left out. To make the Claude API receive `null`, pick a helper by field type. For an optional primitive declared as `param.Opt[T]`, assign `param.Null[T]()`, such as `param.Null[string]()`. For a struct field, assign `param.NullStruct[T]()`. To test afterward whether either kind of field holds null, call `param.IsNull(field)`. Using an illustrative struct `p` and type `Point`:

```go
p.Point = param.NullStruct[Point]()
isNull := param.IsNull(p.Point) // true
```